**Q: One of our MCP servers has no "Connect" button in the Claude for Excel Connectors menu. Broken?**

That is expected if its `mcp_servers` entry has `discover: false`, which is also the default for an entry that has `headers`. In the Claude Office add-ins (Excel, PowerPoint, Word, Outlook) on a third-party platform, `discover` controls whether users sign in with OAuth. With `false`, the add-in connects to the server as soon as it loads, sending only the `headers` configured in the entry, and users see no "Connect" button. A real failure looks different: the "Connectors" menu shows "Connection failed" along with a retry button.